One applicant to a refrigeration repair company looks strong on everything, but his resume never mentions the certification the role calls for. The owner wonders whether to drop him. The hiring-screener skill in Anthropic's small-business plugin tells Claude not to reject a candidate for a missing fact. Instead Claude marks the person "cannot assess" and drafts a short question to them.

The skill's bad example:

```
Candidate 23: no EPA cert listed. Declined.
```

Its good example:

```
Candidate 23: cannot assess — 608 not mentioned, everything else scores
well. Drafted a two-line question. 4 candidates are in this band.
```

The reasoning is that "People who are bad at resumes are not bad at the job." Silently dropping them, the skill says, is how a small business loses the hire it wanted over a formatting problem.